# Design note: a retry layer for Claude structured outputs

**Context.** An extraction service sends JSON schemas to Claude through direct requests, batches and Amazon Bedrock. On models later than Claude 5.5, a response that misses its schema can stop with `schema_enforcement_failed`. The Claude SDK performs no retry at that stop reason, so the service resends from its own code.

**Detection.** Each path needs its own check.

- Batch results label such a request `succeeded`. The service therefore can't rely on the result type to find failures.
- Amazon Bedrock returns a 400 error, or ends a stream with an error. For JSON outputs, the 400 message says "the response could not be completed to match the schema." A stream error might not state the reason, so matching on that text won't catch every case.

**Retry.** After the failed response is discarded, the service sends the request again. The request is valid, which is why a repeat can succeed. A request on a message thread goes out in a new create request. Server tools might have run on the first attempt and can run again, so the design allows for repeated execution.

**Escalation.** A second failure triggers a check that the prompt and the schema ask for the same keys and values. When they match, the request goes to a log or to a human reviewer and is never silently dropped. The service stops resending at that point because more attempts might not help: the input might lack a value the schema requires, or it might be a case the schema has no way to express.